# Case comparison: four empty EFS statuses, four outcomes

Consider four customers' user profiles at platforms that offer Enterprise Frontier Safeguards (EFS) on Claude Platform. Each shows `null` for `programs.efs`, the customer's EFS status, where a status was expected.

The opening move is identical in all four cases: retrieve the individual user profile again, dropping every beta whose name starts with `user-profiles-`. Some of those betas leave `programs` out of the response.

**Case 1: the status appears.** The earlier request had used such a beta, which hid the field. No further action is required.

**Case 2: still `null`, and the customer applied to Anthropic directly.** Diagnosis on the platform's side stops here. A direct applicant has no mark, the platform's record of eligibility, so looking for one or adding one doesn't apply. The status can be empty until Anthropic approves the customer. The platform asks the customer where the application stands.

**Case 3: still `null`, no mark, and the platform found the customer eligible.** A read of `policy_attestations` with the `platform-efs-attestation-2026-11-05` beta shows no mark. The platform follows the procedure to create and mark the user profile. Had the profile stood for the platform's whole application rather than for this customer, the platform would leave it unmarked.

**Case 4: still `null`, although the customer is marked.** The same beta read confirms the mark, yet `programs.efs` stays empty. The platform takes the question to its Anthropic account team.